The 3-statement-model skill in Anthropic's anthropics/financial-services repository defines four core margins, each a profit line divided by Revenue. Gross Margin is Gross Profit / Revenue and measures pricing power and production efficiency. EBITDA Margin is EBITDA / Revenue, measuring core operating profitability. EBIT Margin is EBIT / Revenue, measuring operating profitability after D&A (depreciation and amortization). Net Income Margin is Net Income / Revenue, measuring bottom-line profitability. Their purpose is tracking operational efficiency and enabling peer comparison. When the user asks for margins or the template requires them, Claude displays each percentage directly below its profit line on the Income Statement.